**Never linked, or no longer linked?**

A customer refused with 403 `user_profile_billing_not_authorized` may have had a connection that ended, or may never have had one with this app. The connection status in the Claude Platform OAuth linked billing beta separates the two. An ended connection reads `disconnected`, appears as **Unlinked** on the User profiles page, and records its reason in `last_revoked_reason.type`. A customer with no link to this app reads `not_connected`, even when the profile is linked through a different app of yours, like a separate test app. Until they link, your organization is the only possible payer, through `bill_to: "self"` in `billing_policy`.